# Self-test: matching needs to Claude Desktop features from August 2026

Read each case, decide what applies, and compare with the answer.

**Case 1.** An analyst thinks of a follow-up question while a Research run in Claude Desktop is still working. Must she wait before sending it?

*Answer:* No. Version 1.32885.1 (2026-08-18) added message queueing during Research. Her message is queued and goes out when the report is ready.

**Case 2.** A developer hits the 5-hour usage limit in a Code session, leaves it open, and later finds that it carried on. He does not want that.

*Answer:* Version 1.32352.0 (2026-08-17) made auto-continue the default, so open sessions resume when the limit resets. He unchecks "Auto-continue when limits reset" in the limit banner, and the choice applies to his account.

**Case 3.** A cloud Code session went down the wrong path and its owner wants to back up. What are the entry points?

*Answer:* Rewind, which v1.30096.1 (2026-08-13) brought to cloud sessions, opens from the message menu, with Esc Esc, or with `/rewind`. The same version fixed rewound-away messages coming back when a rewound cloud or Remote Control session was reopened.

**Case 4.** An employee in a third-party (3P) deployment wants her claude.ai data export in the app without handling a zip file.

*Answer:* Version 1.32885.1 added, for 3P deployments, an option to sign in to claude.ai directly from the import wizard. It fetches the data export with no manual zip download.